A commenter returns to anthropics/claude-code-playground, the GitHub repository where the Anthropic DevRel team shares Claude Code setups and demos, and finds that his insulting remark has disappeared. He wants to know who was allowed to delete it. The repository's Code of Conduct gives that authority to community leaders. They are responsible for clarifying and enforcing the standards of acceptable behavior, and they take appropriate and fair corrective action in response to behavior they deem inappropriate, threatening, offensive or harmful. They have both the right and the responsibility to remove, edit or reject comments, commits, code, wiki edits, issues and other contributions that are not aligned with the Code of Conduct. As for an explanation, the document says leaders will communicate reasons for moderation decisions "when appropriate."